**I'm new to this. When Claude runs on Azure through Microsoft Foundry, do I get any say in where my requests are handled geographically?**

You do. Running a request through the model to produce a response is called inference, and Anthropic's changelog says that customers using Claude hosted on Azure in Microsoft Foundry can choose where inference is processed. One of the choices is a US data zone, which Anthropic offers for teams with data residency requirements, meaning rules about the location in which their data is handled. The US data zone was the location option named in the announcement that Claude models were generally available in Microsoft Foundry.